Marisol runs a small landscape design studio with four employees, and each of them works differently. One sits at an office computer all day, two are usually at job sites with their phones, and her nephew, who codes part-time, handles the technical work. Before recommending Claude to the team, she wants a simple list of the ways they can reach it.

Claude can be accessed through five interfaces:

1. Chat, at claude.ai
2. Claude for iOS
3. Claude for Android
4. Claude Desktop
5. Claude Console / API

For her studio, the office designer can pick Chat at claude.ai or Claude Desktop. The two field workers use Claude for iOS or Claude for Android, depending on their phones. Her nephew's route is the Claude Console / API, which is paid for separately even by someone who holds a paid Pro, Max, Team, or Enterprise subscription.